In code review at a grant-writing assistant, someone spots a default branch: any account state that the Python code doesn't know is displayed as "all clear". The states come from Anthropic and say whether an applicant is limited or banned.

They are the enforcement fields on a Claude Platform user profile, the record kept for each end customer. Anthropic can add values to these fields, and each has a defined fallback. An unrecognized `enforcement_status` counts as `restricted`. Inside `enforcement_actions`, the list of open restrictions and bans, an unknown `type` counts as `restriction`, an unknown `reason` as `unspecified`, and an unknown `action` as `null`.

The default branch therefore points the wrong way. This version handles the status correctly:

```python
KNOWN = {"unrestricted", "restricted", "banned"}

def normalize_status(value):
    return value if value in KNOWN else "restricted"
```

The three action fields need matching fallbacks.